**Doesn't the grader in Claude Managed Agents form an overall impression of the output? I figured one fuzzy rubric line would get averaged out by the precise ones.**

Each criterion is scored independently, so a fuzzy line has to be judged on its own terms. In Managed Agents (beta), the grader checks every iteration of an outcome against your rubric and feeds per-criterion gaps back to the agent. Vague criteria produce noisy revision loops, so a noisy loop is a reason to reread the rubric.

Swap impressions for statements that can be graded:

- Vague: "data looks good"
- Gradeable: "CSV has a numeric `price` column"

Go through the Markdown that you pass as `rubric` in `user.define_outcome` and rewrite every line that can't be checked explicitly against the artifact.